# How to try and share your own Claude plugin

These steps take a plugin folder from a trial in Claude Code to an install in claude.ai chat and Cowork.

1. **Load the folder in Claude Code.** The following command makes the plugin available for a single session:

   ```
   claude --plugin-dir <path>
   ```

2. **Check the size.** For chat and Cowork, a plugin may hold up to 5,000 files and 200 MB. Claude Code has no account limits, since its installs are per machine, so a successful trial there doesn't show that the plugin fits these limits.

3. **Upload it for chat and Cowork.** Zip the plugin folder, then choose **Add > Upload plugin** and select the zip. The largest file that **Upload plugin** accepts is 200 MB.

4. **Pick a host if you want to install from a marketplace.** A marketplace is a source of plugins, such as a repository. For one that you add yourself, chat and Cowork accept GitHub and GitHub Enterprise repositories, plus public repositories on GitLab and Bitbucket. Claude Code accepts any Git repository, GitHub shorthand, URL, or local path. A private GitLab repository or a local path therefore serves Claude Code but isn't among the hosts for chat and Cowork. Different rules apply to repositories that your organization syncs to distribute plugins.

5. **Mind the marketplace count.** In chat and Cowork you can add up to 25 marketplaces yourself. The count is kept for your account in each organization.